Arjun maintains a spreadsheet that totals his company's coding costs by filtering the Claude spending CSV for rows labeled Claude Code. The engineering team says automated reviews are running as usual, yet the filter no longer seems to pick up that cost, and unfamiliar entries have appeared elsewhere in the file.

The cause is how spend reporting in Claude usage analytics for Team and Enterprise plans groups activity. Some activity that was previously grouped under Claude Code now appears as separate line items. This includes Code Review and security features. A filter on Claude Code alone therefore leaves that activity out. To get a total comparable with his older reports, Arjun should add the separate Code Review and security line items to the Claude Code rows. Spend data refreshes daily with a one-day delay, so today's activity is not yet included.